A client mentions having held her brokerage account for many years, yet the date on an associate's draft summary is recent. The associate asks which date really shows when the account began.

According to the Schwab read rules in Anthropic's Claude for Financial Advisors plugin, an account's date opened is its `establishedDate`. Two tools return it: `schwab-as-list-accounts` and `schwab-as-list-profiles`. A different field, `linkedToMasterDate`, is the date the account was linked to the firm's master account. It is not the date the account was opened.

This matters because the tool used to find a household's accounts, `schwab-as-list-account-owners`, returns only `linkedToMasterDate`. The rules tell Claude to read the date opened from `schwab-as-list-accounts` instead.